**How long an unreachable server has before an event is gone**

Only a few minutes separate a first delivery failure from a lost event. With organization webhooks on the Claude API (beta), Anthropic tries again a few times in that span and then drops the event if every try fails, which means a short interruption on your side can be enough. Both kinds of trouble count the same way: answering with something other than a `2xx` status, and staying silent past 5 seconds. Either one is recorded as a failed attempt.